**Remote sessions and scheduled briefings**

Remote sessions are Cowork sessions that run on Anthropic's servers, and scheduled briefings in Cowork use them by default. Cowork is the workspace in Claude that connects to your tools. Because the work happens remotely, a scheduled briefing is ready even while your laptop is closed, and it follows you across desktop, web and mobile. Check whether remote sessions are available for your plan.